An M5Stack device running UIFlow can boot-loop when a stored NVS setting such as `boot_option` was written as a blob. ESP-IDF tags blobs and strings separately, so the `nvs.get_str()` call in UIFlow's startup gets `ESP_ERR_NVS_NOT_FOUND` for a blob-tagged key. Removing a previously written blob with `nvs.erase_key(name)` and then writing the key with `set_str` corrects it. This is the reason that the m5-onboard skill in Anthropic's cwc-makers plugin gives for requiring `set_str` over `set_blob`, including in the setter inside `install_apps.py`.